The confused deputy problem, as Anthropic's guide "Zero Trust for AI Agents" applies it to multi-agent systems, arises when a compromised low-privilege agent relays valid-looking instructions to a high-privilege agent, which executes them without verifying the original user's intent. Trust relationships in multi-agent systems are dynamic and often implicit, and the guide says the problem is amplified when agents routinely coordinate and delegate.